**Q: The Zoom Plugin for Claude has sample numbers for RTMS video subscription messages. Those came from the changelog, so I can hard-code them, yes?**

Not without checking. The plugin's RTMS connection reference warns that the March 2026 changelog did not publish numeric values for the new message types, and says to use the protocol definitions before hard-coding them.

Its sample code, sent on the signaling socket, uses msg_type 5 for event subscription, with event_type 8 and 9 for the participant video events, and msg_type 28 to select a participant:

```javascript
signalingWs.send(JSON.stringify({
  msg_type: 5, // EVENT_SUBSCRIPTION
  events: [
    { event_type: 8, subscribe: true }, // PARTICIPANT_VIDEO_ON
    { event_type: 9, subscribe: true }  // PARTICIPANT_VIDEO_OFF
  ]
}));

signalingWs.send(JSON.stringify({
  msg_type: 28, // VIDEO_SUBSCRIPTION_REQ
  user_id: selectedUserId,
  subscribe: true,
  timestamp: Date.now()
}));
```